SEO (search engine optimization) analysts, content strategists, marketers and growth teams are the four groups that one Claude marketplace plugin says it was built for. The areas it lists for them include keyword research, domain analysis, competitor analysis and PPC (pay-per-click advertising). That plugin is Semrush, and its listing appears at claude.com/marketplace/plugins/semrush.